**Q: Script calls `claude --bg`, exits with `Workspace not trusted`. Why?**

Claude Code v2.1.281 made `claude --bg`, and the commands that restart a session, check workspace trust for the session's directory first. What follows depends on where the command runs. From a terminal in that directory, the workspace trust dialog appears if you haven't accepted it yet. Where no dialog can appear, such as in a script, the command exits with the `Workspace not trusted` error.

Accepting the dialog saves trust for the workspace, and both `claude` and `claude agents` show that same dialog. Run one of them from a terminal in the directory, accept, and then rerun your script. Background sessions are managed in agent view, which is in research preview.